An escape-room company generates hints with Claude and wants a dollar ceiling on the workspace used for prototyping. The owner, signed in to the Claude Console as Admin, isn't sure what to click first.

On Claude Platform on AWS, a spend limit needs at least one email recipient, so that comes before the amount. On the **Spend limits** page, an address added to **Email recipients** under **Organization limit** serves both organization and workspace limits. For a workspace limit alone, a recipient under **Workspace limits** is enough. Next, the owner picks the prototyping workspace from the dropdown menu under **Workspace limits** and clicks **Set limit** or **Adjust limit** next to **Monthly spend limit**. An organization-wide limit uses the same buttons under **Organization limit**, with no workspace to select.